Pinning a top-level JWT claim to one fixed string needs no expression language in Claude Platform's Workload Identity Federation. A rule can list claim names as keys and required values as strings, each compared exactly. That approach stops working for a boolean flag, a number, a list, a map or a value nested inside an object; those call for the `condition` matcher, written in Common Expression Language (CEL). The simple string-to-string matcher is named `claims` and sits in the rule's `match` block.